**I figured a service account only appears in Claude's usage data when someone uses its API key. Is that the whole story?**

No, a service account can be the `actor` (the identity a request is attributed to) in three ways in the beta Usage and Cost Analytics API.

A service account key acts as its linked account, so the account is the `actor` and `api_key_id` holds the key's ID. A Workload Identity Federation token involves no API key: the `actor` is the service account the token acts as, and `api_key_id` is `null`. Finally, token usage from some Claude Managed Agents sessions goes to an Anthropic-managed service account (`svac_...`), also with a `null` key ID. That account isn't listed with the service accounts your organization creates.